Two numeric IDs, a branch ref and an event name can describe a trusted GitHub Actions run for the Claude API. Running `gh api repos/example-org/research-agents --jq '.id, .owner.id'` with your own repository's full name outputs the repository ID followed by the owner ID. Store them as strings for `repository_id` and `repository_owner_id`, add `ref = "refs/heads/main"` and `event_name = "push"`, and place all four under `match = { claims = { ... } }` in the Anthropic Terraform provider's `anthropic_federation_rule`. Claims are used because the token's subject format varies.